**I get why the Claude Tag API might block me from moving a channel onto a restricted runner pool, but I'm trying to move it off one. Shouldn't that be allowed?**

The restriction works in both directions. The Claude Tag API (beta, Claude Enterprise organizations only) returns `400` with `runner_pool_restricted` when `settings.environment_id` would place a channel or workspace on a restricted runner pool, and also when it would take one off. The message for a place already on such a pool, where "place" means channel or workspace, is:

```text
settings.environment_id: this place runs on a restricted runner pool, which an organization owner changes in claude.ai
```

Ask an organization owner to make the change in claude.ai.